Raj deployed a lockdown file to every developer laptop at a fintech startup, but a colleague's personal script still fires in Code sessions of Claude Desktop on 3P. The company's Code sessions get their configuration from a Claude apps gateway.

The script is a hook, which runs at a set point in a session. Code sessions that get server-managed settings or a Claude apps gateway's `code` settings ignore the device's Claude Code managed settings file by default, so the file doesn't stop users' hooks there. Raj adds the same keys to those settings too, including:

```json
"allowManagedHooksOnly": true
```

He leaves their `parentSettingsBehavior` as it is. The change reaches further than the desktop app: server-managed settings and gateway `code` settings also apply to Claude Code outside Claude Desktop, such as in the terminal.